Before letting an assistant touch her team's test harness, a QA engineer named Lena wants to read every instruction it will follow. She has cloned the "Picking the Right Model" workshop materials from anthropics/cwc-workshops and asks where to look.

The workshop's Claude Code skill is called `eval-audit-and-sweep`, and its files are laid out like this:

```
.claude/skills/eval-audit-and-sweep/
├── SKILL.md
└── references/
    ├── audit.md
    ├── sweep.md
    └── tau2-bench.md
```

`SKILL.md` is the entrypoint and routes to the two phases, so Lena starts there. `audit.md` is the Phase 1 eval health checklist. `sweep.md` covers Phase 2: the grid of configurations, the instrumentation and the plotting. `tau2-bench.md` holds the sweep specifics for tau2-bench, the Sierra benchmark that serves as a stand-in for attendees who have no eval of their own.